**Q: Our backend is Go and PHP. I assume the `claude-api` skill is really just Python and TypeScript?**

Both of your languages are included. The `claude-api` skill, the open-source Agent Skill that gives Claude reference material for building on Anthropic's APIs, covers eight languages:

- Python
- TypeScript
- C#
- Go
- Java
- PHP
- Ruby
- cURL

That coverage applies to both surfaces the skill documents: the Messages API and Claude Managed Agents (beta), Anthropic's hosted surface for server-managed stateful agents. A Go service that calls the Messages API and a PHP app that starts Managed Agents sessions each get documentation for their own language.